**What the Admin API registration step accomplishes**

Bucket registration through the Claude Admin API informs Anthropic of the Amazon S3 bucket you plan to use for customer-owned storage, a feature of the Enterprise Frontier Safeguards (EFS) beta. The bucket doesn't need to exist at that point, so registration can come ahead of creation. The Claude Console then takes the details you registered and fills them into your setup file. That file still has to be obtained from the Console, even when the rest of the setup is scripted.